Two questions come before a scientist hands any work to an AI: how the collaboration will run, and which data feels comfortable to share. Working through them leaves the learner with personal sharing rules and a grasp of the different ways to collaborate with AI. In Claude Academy's beta course AI Fluency for Scientists, this planning happens in "Lay the groundwork."